**After IT pushed `disableSideloadFlags` through MDM, my local Code sessions in the Claude desktop app lost some plugins and all my claude.ai skills. Expected?**

Yes. `disableSideloadFlags` is a managed Claude Code setting that blocks sideloading flags such as `--plugin-dir`. When it reaches a device through MDM, OS-level policy, or a managed settings file, the desktop app stops passing the plugins it manages itself to Code sessions on your machine. That includes plugins synced from claude.ai and plugins your organization deploys through the app. Those sessions also start without the skills enabled for your claude.ai account.

Plugins that Claude Code installs from marketplaces in managed settings still load. In Claude Desktop on 3P, MCP servers from plugins in the device's `org-plugins` directory remain available. Before Claude Desktop v1.37937.0, these sessions failed at startup instead.